If a member of a Team or Enterprise organization can't find the `/web-setup` command for connecting GitHub to Claude Code, one cause is an organization setting that is still off, since the command stays hidden in that state. The same setting decides whether browser onboarding asks the member to install the Claude GitHub App and to fill in the cloud environment form. When it is on, onboarding skips the App install prompt and creates the **Default** environment in place of the form. That setting is Quick setup, which an Owner turns on.